**Converting an existing tool to on-demand loading**

Making a tool wait until Claude searches for it takes one new key and no change to the schema. In this Python SDK definition for the Claude API, the name, description and input schema are the usual ones, and the last line is the addition:

```python
{
    "name": "search_files",
    "description": "Search through files in the workspace",
    "input_schema": {
        "type": "object",
        "properties": {"query": {"type": "string"}},
        "required": ["query"],
    },
    "defer_loading": True,
}
```

That top-level key is `defer_loading`. On Claude 4.5 and later models using tool search, a tool marked this way reaches the context only upon discovery.